Tracing a bad cell reference backwards from a broken IRR takes longer than spotting it at the point where it was entered. For that reason Claude is told not to hand over a finished Leveraged Buyout (LBO) model unless it has checked in with the user section by section. Related instructions cover three situations: an unclear template structure calls for a question, a conflict between user requirements and the template calls for confirming the user's preference, and verification errors are repaired before work moves on. These rules are in the lbo-model skill of the model-builder plugin in anthropics/financial-services.